The build-agent skill's gotchas file, in Anthropic's Small Business plugin, lists "a vague gate" as a failure mode. A gate is the point where a skill stops for the owner's approval. A prompt like "I've prepared the emails. Ready to proceed?" asks the owner to approve something invisible, and the first time it goes wrong, every gate in the plugin loses credibility. According to the file, a good gate states the count, the recipients, the amounts and the account it sends from.